# Design note: a multi-server bug-fix workflow in Claude Code

**Context.** A development team records production errors in Sentry, writes ticket requirements in Jira, talks in Slack and maintains some internal tools and APIs. The team wants Claude Code to work with the services it already uses.

**Approach.** Claude Code includes a built-in client for MCP, the Model Context Protocol. An MCP server adds functionality to Claude, and the client can connect to several such servers. The design therefore combines one server for each part of the team's process, which tailors Claude Code to this workflow.

**Servers and their roles.**

- **Errors.** A Sentry server fetches production error details. The `sentry-mcp` server lets Claude automatically discover and fix bugs that are logged in Sentry.
- **Requirements.** A Jira server reads ticket requirements. The `mcp-atlassian` server gives Claude access to Jira, and to Confluence as well.
- **Notification.** A Slack server notifies the team when work is complete. With `slack-mcp`, Claude can post a message or reply to a specific thread.
- **Internal systems.** Custom MCP servers cover the team's internal tools and APIs.

**Intended flow.** Error details come in through the Sentry server, the ticket's requirements come in through the Jira server, and the completion notice goes out through the Slack server.

**Rationale.** Each server reaches its own outside service, while the MCP client inside Claude Code connects to all of them. The selection follows the team's own development process, so a team with a different set of services would combine a different set of servers.